Hosting the agent token key set of a self-hosted Claude Managed Agents server away from the issuer URL means the discovery document must point to the new location. By default it points to `<issuer>/.well-known/jwks.json`. Only in this relocated case do you override the address, using `agent_identity.jwks_uri` or `CMA_AGENT_IDENTITY__JWKS_URI`, and you also supply that address to `export-issuer`. Every URL from which your keys are served needs an updated key set after each key change.